**The read-back against the hand calculation in rfq-to-quote**

The read-back check at Gate 3 of the `rfq-to-quote` skill (Claude for Manufacturing plugin) compares a value read from the estimating model with the same value calculated by hand from the drawing. Claude has to display both numbers to the estimator. The skill's own example reads "volume 1.6858 in³ (model) against 1.6858 in³ (hand calc from the drawing)". Reporting only the word "matches" is never acceptable at this gate.